# The `ide` MCP server in the Claude Code JetBrains plugin

While the Claude Code plugin is active in a JetBrains IDE, it runs a local MCP server, a program that offers tools to the Claude Code CLI. The CLI connects to it automatically. Through this link the CLI opens diffs in the IDE's native diff viewer, reads the current selection for `@`-mentions, and lets Claude read inspection diagnostics. The server's name is `ide`. It doesn't appear in `/mcp`, since it has nothing to configure, but an organization that allowlists MCP tools with a `PreToolUse` hook needs to know about it.

**Connection.** The operating system assigns an ephemeral port, which you cannot configure. Traffic uses unencrypted `ws://`. Every IDE start produces a new random auth token, stored in `~/.claude/ide/<port>.lock`, or under `$CLAUDE_CONFIG_DIR/ide/` when `CLAUDE_CONFIG_DIR` is set. The CLI presents the token in the `X-Claude-Code-Ide-Authorization` header. On loopback, TLS would not protect against a local attacker, because a process that can capture the traffic can also read the lock file.

**Tools.** The server hosts several tools, and the model sees exactly one: the read-only `mcp__ide__getDiagnostics`, which is the name hooks see. It returns the errors and warnings the editor shows, one file per call. That file is the one Claude names, or the active editor's file if Claude names none. The other tools are internal RPC for the CLI's interface, such as opening diffs and reading selections, and they are filtered out before the tool list reaches Claude. The plugin gives the model no code-execution tool.